**I'm new to Claude Tag and about to set up my first federated connection. Is there anything to decide beforehand, or can I just click through?**

Work out where Claude should use the connection: in particular channels, in particular workspaces, or in all of Slack. A federated connection, which lets Claude Tag prove its identity to your gateway, cloud role, or authorization server with a short-lived token, gets its reach from a bundle. The bundle holds the connection and has a list of places where it applies, and the connection applies wherever its bundle does.

That reach isn't unconditional. It stays within Claude Tag's limits for channels with guests and for Slack Connect channels, so check those limits if such channels are on your list.